A legal-research tool written in Python calls Claude from dozens of places through the regular `Anthropic()` client, both for single messages and for sessions in the beta namespace. Its maintainers want to switch to AWS authentication and billing, and they have budgeted weeks for rewriting each call behind an adapter.

On Claude Platform on AWS, the Anthropic-operated route to Claude through AWS infrastructure, the difference lies in how the client is built. Once constructed, it is used exactly like `Anthropic()`: `client.messages.create(...)`, `client.beta.sessions.*` and the other calls keep their form, and model IDs stay bare.

```python
from anthropic import AnthropicAWS

client = AnthropicAWS()  # in place of Anthropic()
client.messages.create(
    model="claude-opus-5-6",
    max_tokens=1024,
    messages=[{"role": "user", "content": "Summarize this clause."}],
)
```

This constructor call relies on `AWS_REGION` and `ANTHROPIC_AWS_WORKSPACE_ID` being set. Some individual features are exceptions to parity with the first-party API.